**Claude Console and API key creation**

Claude Console is where API keys for the Claude API are created. A developer logs in to their Claude Console account and creates the key there. The resulting key is then used to make requests to the API, including the test request that a developer sends when programmatically verifying a connection to the Claude API.